**Does Claude's cost endpoint tell me how many requests sit behind each dollar figure, or do I need a second call?**

It depends on your grouping. In the Usage and Cost Analytics API (beta), the `cost` object from `GET /v1/organizations/analytics/cost` has four fields: `amount`, `list_amount`, `currency`, and `requests`. Grouping by something like `model` leaves `requests` usable.

Add `cost_type` or `token_type` to `group_by[]`, though, and `requests` is `null` on every row:

```json
"cost": {
  "currency": "USD",
  "amount": "41280.000000",
  "list_amount": "51600.000000",
  "requests": null
}
```

If you need that breakdown plus counts, make another request without those two dimensions, or use `GET /v1/organizations/analytics/usage`, which also reports request counts.